A mobile team names its branches after unreleased features, and Claude regularly fetches code, pushes commits, and opens pull requests for them from Slack and from claude.ai/code. Their tech lead is curious which repository and branch names end up in Anthropic's records when traffic runs through the team's own proxy.

With a self-hosted Agent Proxy, in both claude.ai/code sessions and Claude Tag sessions, Anthropic can keep records with identifiers for fetches, pushes, and pull requests through Anthropic-managed git. It can also keep such records for credential sign-in failures and for tokens it issues for model calls.

The git records differ in detail. Fetch and push records can include a hash of the repository name. Pull request records include the repository and branch names. The records of fetches, pushes, and pull requests don't follow the organization's data retention period.